At a marketing agency that is closing out Claude Enterprise, the IT manager suspects that some designers will sign up for Claude on their own with work email addresses once the company seats are gone. The agency now uses Claude Desktop on 3P, in which the desktop app sends inference through its own cloud provider, and he would like work to stay there.

During the wind-down, two controls cover personal accounts on the agency's domain and network: Restrict organization creation and Tenant Restrictions. He uses both. If the agency manages the desktop app with the Enterprise Admin Console, he must include the new organization's ID in the allowed list. Console customers use Tenant Restrictions to limit claude.ai and api.anthropic.com to their own organizations rather than blocking those hosts.